**Q: We already export Claude traces to our OpenTelemetry collector. Can I edit that export setup through the API, or must I make a new one?**

You can edit it in place. The Claude API has a beta endpoint for this, Update a Telemetry Destination:

```
POST /v1/organizations/telemetry_destinations/{destination_id}
```

A telemetry destination is the organization-level record of an OTLP/HTTP endpoint that receives exported spans. This one call can change three kinds of things: the destination's settings (such as its name, URL, headers and traces options), its state (enabled or disabled), and which workspaces it covers.

The path parameter `destination_id` is the ID of the destination you want to change, and it has the form `tdst_...`. Send at least one field in the JSON body.